**`X-Api-Key` disappears on PHP beta calls**

*Weird one! I put `X-Api-Key` in my client's `extraHeaders`, and some calls under `$client->beta` reach our gateway without it. What's going on?*

A request that has its own `extraHeaders` replaces the client's, and every `$client->beta` endpoint that needs a beta header has them. That makes client-level `extraHeaders` the wrong place for this. The Anthropic PHP SDK for Claude API version `2026-10-21` sends the key as a bearer token, and a middleware moves it back:

```php
use Anthropic\Client;
use Psr\Http\Message\RequestInterface;
use Psr\Http\Message\ResponseInterface;

$sendXApiKey = fn (RequestInterface $request, callable $next): ResponseInterface => $next(
    $request->withoutHeader('Authorization')->withHeader('X-Api-Key', $apiKey)
);

$client = new Client(apiKey: $apiKey, requestOptions: ['middleware' => [$sendXApiKey]]);
```

The function removes `Authorization`, adds `X-Api-Key`, and hands the request on through `$next`.